When a user toggles an agent's orchestration mode (default fan-out to parallel subagents) halfway through a Claude API session, the application leaves the top-level `system` field alone. That field never changes in Anthropic's example, so the cached prefix is still intact after the toggle. The on and off signals travel instead as mid-conversation system messages. Before adopting this design, confirm that the chosen model and platform support those messages, because the mode's switch depends on them.